An operations lead who finished the core exercises early wants the research agent to see the open questions tracked in her team's issue tool. Anthropic's Deal Desk workshop for Claude Managed Agents has an optional feature for this: the coordinator agent can read open diligence issues from Linear over MCP, with the end user's Linear token held in a Vault. To try it, she fills `LINEAR_API_KEY` and `LINEAR_TEAM_ID` in `.env`, then creates some fictional diligence issues:

```bash
./bin/seed-linear.sh
```

Next she creates a Vault holding the same Linear token and sets `VAULT_ID`. The last step happens in the Deal Desk UI, where she toggles "MCP" on in the New Session modal.